Lena runs a small product team that shelved an AI feature a few months ago because it did not work well enough. A teammate now proposes trying the identical idea again, and she suspects that this means the team learned nothing.

Boris Cherny, creator of Claude Code at Anthropic, spoke to this instinct in the Office Hours interview with DoorDash's Andy Fang. Before LLMs (large language models), he said, repeating the same idea over and over was "like the worst idea," sort of dysfunctional, because a team should be learning.

He observed that things now go differently. Someone tries something with an old model and the product does not really work, then tries that exact idea a couple of months later with a newer model, and "Sometimes it just works." Cherny named no model versions and said "sometimes," so Lena's retry is reasonable but not guaranteed.